Back from vacation, an engineer on a bike-sharing app pulls a week of commits and can't tell which agent, environment or deployment files her colleagues touched. She doesn't have to work it out. With the `ant` CLI (version 1.30.0 or later), which manages Claude API resources from files, she runs:

```bash
ant apply
```

Given no arguments, the command reconciles every file tracked by `claude-lock.json`, the lockfile recording which resource ID each file created. Suppose a teammate also added `agents/repair-dispatch.md` and never applied it. At a terminal, `ant apply` lists untracked resource files found under the lockfile's directory and offers to add them. That offer depends on having a terminal: in CI, a bare `ant apply --yes` skips a newly added file, so name the directory with `ant apply --yes .`.